**The text editor tool fixing `primes.py`: `view`, then `str_replace`**

The text editor tool (`str_replace_based_edit_tool`, type `text_editor_20250728`) lets Claude repair code through the Claude Messages API. In a worked example, `claude-opus-5-6` is told that `primes.py` has a syntax error. It first issues `view` to read the file. After the application returns the contents, the model issues `str_replace` to add the colon missing from a `for` line. The two `input` objects, in order:

```json
{"command": "view", "path": "primes.py"}
```

```json
{
  "command": "str_replace",
  "path": "primes.py",
  "old_str": "    for num in range(2, limit + 1)",
  "new_str": "    for num in range(2, limit + 1):"
}
```